Tomás, an intern on a hedge fund desk, types a one-line request for stock ideas and gets questions back. This is the first step of the idea-generation skill in Anthropic's anthropics/financial-services repository, which tells Claude to ask the user for six parameters before screening:

- Direction: long ideas, short ideas, or both
- Market cap (company size by market value): large, mid, small, micro
- Sector: a specific sector or cross-sector
- Style: value, growth, quality, special situation, event-driven
- Geography: US, international, global
- Theme: any specific thematic angle, such as AI, reshoring or aging demographics

The answers matter because the skill's next step runs screens based on the chosen style. Tomás can save a round of questions by stating all six up front, for example long, small cap, cross-sector, value, US, reshoring.